**Decision guide: is the Ableton Knowledge plugin a fit?**

Four questions help someone decide whether to add Ableton Knowledge, a plugin from the Claude marketplace, and how far to rely on it.

**1. Is your product covered?** The plugin handles questions about Ableton Live, Push, Move, Note, Cloud, Link and Max for Live. If your question concerns one of these, Claude searches product manuals, official release notes, knowledge base articles and video tutorial transcripts for an answer.

**2. Do you need an official Ableton product?** Ableton made the plugin, but its listing marks it "Experimental" and calls it a prototype that is not an official Ableton product. Anyone who requires an official product should take that label into account.

**3. Do you want to know who the developer is?** The plugin's developer tier is "Verified". In the Claude marketplace, that tier is for plugins from developers whose identity has been verified by Anthropic. The definition concerns the developer's identity, and the listing's accuracy warning still applies.

**4. How important is the answer?** The listing warns that results may be incomplete, outdated or incorrect. Its instruction is to "Always verify important information against official documentation." If you plan to act on an important answer, check it there first.